An exhibit designer at a science museum is prototyping a video station where visitors see a green box follow their faces on a call. His developer needs a way to find faces in the camera image and draw on it as it streams.

The Zoom plugin's Video SDK Web reference does this by combining `VideoProcessor`, which modifies frames before transmission, with the face-api.js library:

```javascript
import * as faceapi from 'face-api.js';

class FaceDetectionProcessor extends VideoProcessor {
  async processFrame(input, output) {
    const ctx = output.getContext('2d');
    ctx.drawImage(input, 0, 0);
    const detections = await faceapi.detectAllFaces(input);
    detections.forEach(detection => {
      const box = detection.box;
      ctx.strokeStyle = '#00ff00';
      ctx.lineWidth = 2;
      ctx.strokeRect(box.x, box.y, box.width, box.height);
    });
    return true;
  }
}
```

`processFrame` is declared `async` and awaits the detection call. Each detection carries a `box`, which `strokeRect` outlines over the drawn frame before the method returns `true`.